**How to move a slow report tool behind an MCP tunnel in Claude Enterprise**

Suppose your MCP server has a tool that builds a sales report and sometimes takes several minutes. These steps prepare it for use through a Claude Enterprise MCP tunnel, where a proxy in your tunnel stack connects to the server.

1. **Confirm that the server is reachable over IPv4.** The proxy doesn't use any other IP version to connect to MCP servers.

2. **Check the server's address against the allowed ranges.** Out of the box, the proxy accepts only the RFC 1918 private ranges. For an address elsewhere it logs `IP validation failed` and doesn't connect, so allow that address range first.

3. **Measure the tool's slowest run.** A tool call gets up to 240 seconds under the size and timeout limits for connectors. A report that needs five minutes doesn't fit, so reduce the work that one call does.

4. **Make a repeated call harmless.** Staying under 240 seconds doesn't guarantee completion. Calls in progress can fail when the connections of the stack's tunnel client close, and those closures are routine at any hour. A failed call must be sent again, by Claude or by the member. The longer a call runs, the greater the risk. If the report tool also writes a record, make sure a second call doesn't write a duplicate.

5. **Tell members to expect a sign-in.** Each member completes the OAuth sign-in to the MCP server. Auto-connect with Enterprise Managed Auth isn't an option here, because it doesn't work through a tunnel.